Three department heads want Claude Enterprise for their teams. The security chief of the publishing company would like to approve, but he has no ongoing way to notice a risky prompt or to understand the behavior around it.

Noma Security's AI Detection and Response (AI-DR) integration with the Claude Compliance API addresses this. It gives security teams continuous visibility into Claude Enterprise usage and detects sensitive-data exposure, risky prompts, and policy violations with behavioral context. The Compliance API is what makes Claude Enterprise data available to such platforms, including chats, uploaded files, projects, and activity feed events such as logins and admin actions.

Before connecting Noma, he asks the organization's Primary Owner to enable the Compliance API from Organization settings > API; only that role can. The Primary Owner or an Owner then clicks "+Create key" under Keys to make an access key.